A deployable starter app to clone is found in anthropics/claude-quickstarts, and installable Claude Code plugins are in anthropics/claude-plugins-official. For API notebooks and tutorials the place is anthropics/claude-cookbooks. Demo apps for the Claude Agent SDK are in anthropics/claude-agent-sdk-demos, while anthropics/skills has the skills spec along with Agent Skills examples. These pointers come from the "Looking for something else?" table in the README of anthropics/claude-code-playground.